**Comparison: how visible is an outside change, and what does apply do with it?**

Drift means a difference between the configuration and the real object, caused by a person or an agent working outside Terraform. The Anthropic Terraform provider handles drift differently by resource.

| Outside change | In a plain `terraform plan` | After the next `terraform apply` |
| --- | --- | --- |
| A federation rule is disabled in a workspace named by an `anthropic_federation_rule_workspace` | The change appears | The rule is enabled there again |
| A federation rule is enabled in another workspace | No changes reported | The rule stays enabled there, and state saves the new `workspace_ids` list |
| A version of an `anthropic_skill` is published | A "Skill changed outside Terraform" warning, with no detail about the files | The declared files are published as a new version |

The second row is the easiest to miss. Only `terraform plan -refresh-only` reveals the added workspace, and only until an apply stores the list. Both federation rows describe edits to `workspace_ids` alone while `applies_to_all_workspaces` is `true`, because the rule is then enabled in every workspace. The Compliance API records both kinds of federation change along with who made them.

Memory documents in Claude Managed Agents differ because their drift is expected. Agents edit them during sessions, and a configuration that manages the same content can overwrite that work. Decide who owns each document. Where agents own it, add this line to its `anthropic_beta_memory` resource:

```hcl
lifecycle { ignore_changes = [content] }
```